A Q4 product launch project is one example of how to use projects in the Claude apps. A project is a self-contained workspace with its own chats, instructions and knowledge base, which is the set of uploaded documents that Claude references. For a launch, the knowledge base holds the product specs, the competitive analysis and the notes from messaging brainstorms. Claude then has that context available for any question asked or any document drafted inside the project.